**Q: I'm new to Zoom RTMS and debugging locally. Waiting five minutes every time my webhook setup is broken is painful. How do I make the bot fail sooner?**

Switch to the fail-fast profile for development and testing. It comes from the RTMS (Real-Time Media Streams) bot example in the partner-built Zoom plugin for Claude, in anthropics/knowledge-work-plugins:

```bash
export RTMS_CONNECTION_MAX_ATTEMPTS=2
export RTMS_CONNECTION_RETRY_DELAY_MS=2000      # 2s
export RTMS_RECONNECT_MAX_ATTEMPTS=1
export RTMS_RECONNECT_BASE_DELAY_MS=1000        # 1s
export RTMS_WEBHOOK_WAIT_TIMEOUT_MS=60000       # 1min
```

The last line addresses your complaint directly, cutting the wait for the `meeting.rtms_started` webhook from five minutes to one. The others limit the bot to two initial connection attempts two seconds apart and a single mid-stream reconnection attempt with a one-second base delay.